**Q: New to this plugin. What does a variant that never got built look like in the manifest, and why not just give it a zero?**

In the worked example of the claude-for-manufacturing variant manifest contract, failed and skipped variants stay in the manifest with `document_ref: null`, empty `properties: {}` and a `status_detail` that explains what happened. The skipped one includes these fields:

```yaml
- variant_id: V-006
  parameter_values: { wall_thickness: 4.0, rib_count: 3 }
  status: skipped
  status_detail: "Requested hole_pattern variation is not a driving parameter in the base model; see parametric_check.requested_not_driving."
  document_ref: null
  properties: {}
```

The `trade-study-report` skill, which consumes the manifest, must report such variants as unevaluated options rather than scoring them at zero. On any lower-is-better mass criterion, a zero would rank them best.